**Logging and redaction in a bash tool implementation**

Logging and redaction are two security controls for the Claude API bash tool (`bash_20250124`), added beyond running the session in an isolated environment. Logging records every command together with its output, so that what ran can be audited. Redaction strips credentials and other secrets from a command's output before the application returns it to Claude in a `tool_result`. Both are the application's job, because the bash tool is a client tool and the application owns the shell where commands execute.